Reading notes in Zoom Contact Center involves two admin OAuth scopes, as recorded in the granular scopes reference of the Zoom plugin for Claude. Listing notes or engagement notes requires `contact_center:read:list_notes:admin`, and fetching one note requires `contact_center:read:note:admin`. Changing a note breaks the naming pattern, because the reference lists its scope with no `:admin` ending at all: `contact_center:update:note`.